Priya works on a small engineering team that lives in its chat workspace. She has two wishes that she assumed would need two different tools. She wants an AI assistant that can work with her team's workspace, and she also wants help building a custom app for that same chat platform.

One entry in the claude.com plugin marketplace covers both. The Slack plugin is described there as "Slack AI tools for users and developers." The user side lets people interact with their workspace via the Slack MCP server. The developer side provides skills for developing Slack apps.

Priya can therefore rely on the Slack MCP server connection when she wants to work with her team's channels and conversations, and she can turn to the plugin's skills when her job is building the Slack app.